**Q: Our lab runs a mix of cell counters, plate readers and qPCR machines. Which instruments can the instrument-data-to-allotrope skill handle?**

The instrument-data-to-allotrope skill belongs to the bio-research plugin in Anthropic's knowledge-work-plugins GitHub repository. It converts instrument files to Allotrope Simple Model (ASM) format and lists these key supported instruments by category:

| Category | Instruments |
|---|---|
| Cell counting | Vi-CELL BLU, Vi-CELL XR, NucleoCounter |
| Spectrophotometry | NanoDrop One/Eight/8000, Lunatic |
| Plate readers | SoftMax Pro, EnVision, Gen5, CLARIOstar |
| ELISA | SoftMax Pro, BMG MARS, MSD Workbench |
| qPCR | QuantStudio, Bio-Rad CFX |
| Chromatography | Empower, Chromeleon |

These are only the key entries. If your instrument is missing, check the skill's `references/supported_instruments.md`, which holds the complete list along with the Vendor enums.